MCP connection failures aren't all retried in self-hosted Claude Managed Agents: your server never retries some of them. If you have fixed the cause and sent the session a message but the MCP tools are still absent, start a new session. When the failure was a `401` error, give that new session a vault holding the MCP server's credential.